Streaming refusal handling is the logic that deals with a Claude stream stopped by a safety classifier, and four kinds of app behavior call for it. The first is displaying text while it arrives. The second is acting on partial output, a tool call for instance, before the response has ended. The third is carrying on a conversation after a stream stopped early. The fourth is following the events of a session in Managed Agents, which is in beta.